**Q: I'm searching Claude model tiers and effort levels against my eval to cut cost. A cell just met my quality bar. What next?**

Picture the search as a grid: each row is a model tier, each column an effort level, rising to the right. When the cell at tier k and effort e clears your quality floor, record it as the incumbent (the best answer so far) and call its cost c*. Discard the remaining cells in tier k's row, then move down one tier to the smaller model. From that point on, enter only cells whose projected cost is below c*. If the pass sits inside your eval's noise bar, rerun it before promoting it.